Each time you ask the Compliance API for an organization's Security posture results, every security control is evaluated again at that moment. Two requests for the same organization therefore trigger two separate evaluations.

```bash
curl --fail-with-body -sS \
  "https://api.anthropic.com/v1/compliance/organizations/91012d09-e48b-438e-a489-1bebfd8fa6f9/security_posture" \
  -H "x-api-key: $ANTHROPIC_COMPLIANCE_ACCESS_KEY" \
  -H "anthropic-version: 2026-10-21"
```

The call needs a Compliance Access Key that covers the organization and holds `read:compliance_org_data` or `read:org_audit`. Very recent changes, from the last few minutes, can be missing from what comes back. The moment at which the controls were evaluated for this request is reported in the `evaluated_at` field.